**Q: I sell on Shopify. Can Claude Duet work on my store, and can I see a design before customers do?**

Claude Duet, Anthropic's proactive agent app, can set up a Shopify store, design it, and manage it. It reaches business tools like Shopify through the connectors and plugins in the Claude Marketplace. On previewing, Anthropic's article introducing Claude Duet described a richer visual editor as "coming soon." That editor will let you design your storefront and preview it before anything goes live. The article presented it as a planned addition, separate from the setup, design, and management abilities it listed as things Claude Duet can already do.